Taking over a half-finished tuning effort for a Claude-powered museum audio-guide script writer, a contractor has no chat history and five round directories full of JSON. She starts opening transcripts one at a time to work out where things stand.

The quicker route in Claude's eval hill-climbing loop is `narrative.md`, the file that holds the per-round status table and a short paragraph on which variant is winning and why. The full report viewer renders this file in its NARRATIVE panel. Without the full viewer, `narrative.md` itself is the file to open. The loop rewrites it after each scored round, and keeping it current lets a user, or a resumed session, read the state of play at any point in one screen. The contractor reads it first and learns the best round and the next planned change.